**Q: How does an MCP client find out where to send the user to log in? I never configured that anywhere in the client.**

A: The Model Context Protocol (MCP) server tells it. On HTTP-based transports, the client fetches the server's Protected Resource Metadata (PRM) document, defined in RFC 9728, to learn which authorization servers the MCP server trusts:

```json
{
  "resource": "https://your-server.com/mcp",
  "authorization_servers": ["https://auth.your-server.com"],
  "scopes_supported": ["mcp:tools"]
}
```

`authorization_servers` must contain at least one entry, so an empty list isn't valid. `resource` identifies the MCP server by its URL. The client picks one of the listed authorization servers, the services that authenticate users and issue tokens, and then fetches that server's own metadata to get its endpoints.